**An exception right after a capped result**

Your loop receives a result message saying the turn or spend limit was reached, and then an error is raised: this is the expected sequence for a single-shot `query()` in the Claude Agent SDK when `max_turns` / `maxTurns` or `max_budget_usd` / `maxBudgetUsd` is hit. Code placed after the loop is reached only if a try block surrounds the iteration.

```python
import asyncio

from claude_agent_sdk import ClaudeAgentOptions, ResultMessage, query

async def main():
    try:
        async for message in query(
            prompt="Summarize the open TODOs in this repo",
            options=ClaudeAgentOptions(max_turns=8),
        ):
            if isinstance(message, ResultMessage) and not message.is_error:
                print(message.result)
    except Exception as error:
        print(error)

asyncio.run(main())
```